Lucía maintains a small documentation site alone. She wants Claude Code's background sessions to change the files in the checkout she already has open, not a separate copy. On other days she connects from the Desktop app over SSH to a build server and would like the extra checkouts there to land somewhere she chooses.

Both wishes concern git worktrees, and each has its own key. `worktree.bgIsolation` can let background sessions edit the working copy without a worktree, and it can go in any settings file: user, project, local or managed.

`worktree.location` chooses where Desktop SSH sessions create their worktrees on a remote machine. Its scope is much narrower: it works only in the user file, `~/.claude/settings.json`. Lucía shouldn't place it in `.claude/settings.json`, `.claude/settings.local.json` or managed settings.